A first-year investment banking analyst has a valuation spreadsheet that is misbehaving, and she wants to know where the fixes are written down. She built it with the dcf-model skill, part of the model-builder agent plugin in Anthropic's GitHub repository anthropics/financial-services. DCF stands for discounted cash flow.

The skill includes a DCF Model Troubleshooting Guide at this path:

```
plugins/agent-plugins/model-builder/skills/dcf-model/TROUBLESHOOTING.md
```

The guide names three occasions for reading it: when `recalc.py` shows errors, when valuation results seem unreasonable, or when the case selector (the cell used to switch scenarios) is not working properly. Its three parts match those occasions. "Model Returns Error Values" covers #REF!, #DIV/0! and #VALUE! errors. "Valuation Seems Unreasonable" covers an implied price far too high or far too low. "Case Selector Not Working" covers a consolidation column that does not update.